**Measuring share of voice in LLM responses**

Measuring share of voice in the responses of large language models (LLMs) is one of the tasks that a plugin in the Claude marketplace is listed as supporting. The same plugin is described as a way to audit link profiles, compare how competitors perform and find keyword opportunities. These claims come from the marketplace listing for Ahrefs, the "SEO & AI search analytics" plugin.